# README: how this desktop recipe manager logs you in

## Status

The app uses signing in with Claude. Anthropic offers it as a Beta Service, meaning prerelease software covered by the Service Specific Terms and your agreement with Anthropic, such as the Commercial Terms of Service. Its behavior, parameters, and endpoints can change during the beta, and it might not be suitable for production use.

## Registering your own copy

Contributors who create their own app for sign-in need two settings.

**Redirect URI.** The callback arrives on the local machine. Any of `localhost`, `127.0.0.1`, and `[::1]` is allowed for a desktop or CLI app, whichever of the two client types it is. Register an asterisk as the port so that any port is accepted, and let the running app send the port it actually opened:

```text
registered:    http://localhost:*/callback
redirect_uri:  http://localhost:53124/callback
```

**Offline access.** Three scopes are on from the start: `openid`, `email`, and `profile`. The fourth, `offline_access`, isn't. Turn on **Offline access** under the app's **Permissions** tab before requesting it.

## What the app asks for

```text
scope: openid email profile offline_access
```

- `openid` returns an ID token, which identifies the person who signed in.
- `email` adds the email address to that ID token, and the app shows it on the account screen.
- `profile` adds the person's name, which appears beside saved recipes.
- `offline_access` gives the app a refresh token that stands for the other three scopes.

If you trim the list in a fork, keep `openid` for as long as `email` or `profile` remains, because both need it.